**Revoke first when a key may have leaked**

Failed requests and exiting runners are possible on a Claude Code self-hosted Agent Proxy in the gap between revoking its key and installing another. If the key may have leaked, you still revoke before doing anything else, using Organization settings > Cloud environments. Installing the replacement comes second, followed by two checks: `claude self-hosted-agent-proxy doctor` for the key, and a `200` from `/readyz` for the proxy's readiness. This sequence opens the response to a leaked Agent Proxy key.